**Anthropic finished converting our Standard and Premium seats to Claude Enterprise seats. Do I need to tell staff to do anything, or is it only admins who have follow-up?**

There is one step for everybody: log out of Claude and log back in. It applies to all employees in the Claude Enterprise organization, which covers the Primary Owner, the Owners and ordinary Users alike. Signing in again refreshes the experience and makes sure that legacy settings from the old seat structure aren't still cached. The right moment is after the migration has completed, so a short message to the whole organization at that point, asking people to sign out and back in, covers it.